**`{workdir}/skills/` in a self-hosted sandbox**

`{workdir}/skills/` is the directory where an agent's skills land in a `self_hosted` Claude Managed Agents (beta) environment. The SDK helpers `EnvironmentWorker` / `AgentToolContext` fetch the skills into it, and that fetch needs two things: a `client` and a `session_id`. In a `cloud` environment no such setup exists, because skills are downloaded automatically.